A developer named Tomas is trying out the multi-agent research system in Anthropic's anthropics/claude-agent-sdk-demos repository. He wants to know which requests will produce a short document for senior readers, so he can tell his colleagues how to phrase theirs.

The answer is in the executive-briefing skill, the research agent's instruction file for turning findings into executive-ready briefings. It says the skill activates when the conversation mentions any of nine phrases:

- "executive summary" or "executive briefing"
- "C-suite", "board presentation" or "leadership team"
- "stakeholder update" or "management report"
- "one-pager" or "key takeaways"

Some of these name the audience and others name the kind of document. A colleague who asks for a one-pager on a topic uses a listed trigger, and so does one who asks for the key takeaways or a stakeholder update.